A game developer has written a Claude Code mod, a plugin whose code draws its own interface, and its side panel has a button that rerolls test data. She presses the button's shortcut key while her cursor sits in the prompt, and the button doesn't react.

The missing piece is keyboard focus. In Claude Code, a key press reaches one of a mod's controls, and runs that control's callback, only while the mod's pane or band (the strip above the prompt) has keyboard focus. She can press Ctrl+X then Tab to give the pane focus, and then use the key.

Two cases work without focus: a digit hotkey on a button in the band, and an `action` binding. In the VS Code extension, buttons have no hotkeys at all, so there she clicks the button or presses Enter on it.